**Q: "Invalid or expired Registry JWT token" when publishing. Fix?**

Authenticate with the MCP Registry again. The message concerns your login token, and re-authenticating resolves it. If you use GitHub-based authentication, run:

```bash
mcp-publisher login github
```

The `mcp-publisher` CLI prints a link, `https://github.com/login/device`, along with a code such as `ABCD-1234`. Open the link, enter the code shown in your terminal, and authorize the application. Once the terminal reports "✓ Successfully logged in", retry the publish:

```bash
mcp-publisher publish
```

The MCP Registry is still in preview, and problems that persist can be reported on GitHub at `https://github.com/modelcontextprotocol/registry/issues`.